**SEO Optimize Listing for Etsy: an overview**

SEO Optimize Listing for Etsy is a plugin listed in the Claude marketplace for people who sell on Etsy. SEO stands for search engine optimization, the work of making a page easier to find through search, and the plugin applies that work to Etsy listings. According to its marketplace page, it checks a listing's SEO, writes a clear title and 13 tags from keyword data, improves the description, and sets the right category and attributes.

The scope of a job can be small or large. A seller may have the plugin work on a single listing or on a whole group of them. In both cases, the marketplace page states, the seller approves every change.

Two kinds of component make up the plugin. The first is a connector, a link to an outside service. It is named Makebox, and it connects to `mcp.makebox.ai`. The second is a set of five skills, each of which covers one kind of seller request:

- `category-and-attributes`
- `check-listing-seo`
- `improve-description`
- `optimize-many-listings`
- `write-title-and-tags`

The skill names line up with the tasks in the plugin's description. Checking SEO, writing the title and tags, improving the description, and setting the category and attributes each have a skill of their own. The remaining one, `optimize-many-listings`, corresponds to working on a group of listings.